For an agent to find your code already cloned when its session begins, the repository has to be named in the request that creates the session. First check who has commit rights, since those people can give the agent instructions through skills in `.claude/skills`. Confirm too that your self-hosted Claude Managed Agents server allows the Git host. Then supply the HTTPS URL and an access token in a `github_repository` resource, which serves GitHub and every other allowed host.